**Seeing why auto mode didn't run an action**

When Claude Code's auto mode denies an action because the server's classifier gave no verdict, an interactive session may show only a dim row under the tool call, `Not run · auto mode's check had no usable answer`. You have two useful moves. To take over approvals, leave auto mode for another permission mode. To see the actual wording of the `gave no verdict` denial, open the transcript viewer, whose shortcut is `Ctrl+O`.